A script that posts to a Claude Code session's inbox socket, where messages for that session are delivered, can send a token along with the post. Hooks and Bash commands receive the token in their environment whenever the session has bound such a socket. Accidental sharing is recoverable because the token is revocable. Settings `env` blocks have no power to assign it. The environment variable carrying it is `CLAUDE_CODE_MESSAGING_TOKEN`, and it requires Claude Code v2.1.228 or later.